# Setting up both prompt caches for a long Claude Haiku 4.5 agent loop

This procedure covers a Python agent with a Claude Haiku 4.5 executor (the model doing the task), thinking turned on, and `claude-opus-5-6` as advisor (the model it consults). The advisor tool is in beta under `advisor-tool-2026-03-01`. It has two caching layers, and they are independent.

**Step 1: cache the advisor's transcript.** Add `caching` to the tool definition:

```python
tools = [
    {
        "type": "advisor_20260301",
        "name": "advisor",
        "model": "claude-opus-5-6",
        "caching": {"type": "ephemeral", "ttl": "5m"},
    }
]
```

Each advisor prompt equals the previous one plus a single new segment. Every call writes a cache entry, and its successor reads up to that point and pays only for the delta.

**Step 2: cache the executor's prompt.** Treat `advisor_tool_result` as an ordinary content block: a `cache_control` breakpoint positioned after it in a later request hits. Results returned as `text` and as `encrypted_content` cache the same way, since the executor's prompt always holds the advice in plaintext.

**Step 3: keep all thinking turns.** Without explicit `clear_thinking` configuration (a context editing setting), Haiku models through Claude Haiku 4.5 default to `keep: {type: "thinking_turns", value: 1}`, as do Opus models before Claude Opus 4.5 and Sonnet models before Claude Sonnet 4.6. That shifts the advisor's quoted transcript every turn and causes advisor-side misses, which raise cost without affecting the advice. Set `keep: "all"`. Claude Haiku 5.5, Claude Opus 4.5 and later Opus models, Claude Sonnet 4.6 and later Sonnet models, and Claude Fable and Claude Mythos models already keep all turns by default.

**Step 4: verify.** In `usage.iterations`, `cache_read_input_tokens` should be non-zero from the second `advisor_message` entry onward.